`Category` and `Explanation` are the two `StopDetails` properties to read when a Claude API response is a refusal. In the Anthropic C# SDK, code first confirms that `StopReason` is `"refusal"` and binds the non-null `StopDetails` to a variable with the pattern `is { } details`. The category is then read through `Raw()`, using the null-conditional `?.`, while the explanation is read as it is:

```csharp
if (response.StopReason == "refusal" && response.StopDetails is { } details)
{
    Console.WriteLine($"Category: {details.Category?.Raw()}");
    Console.WriteLine($"Explanation: {details.Explanation}");
}
```